Hosting migration for Claude in Microsoft Foundry replaces a deployment under one hosting option with a deployment under the other. The two options are Hosted on Azure, where inference runs on Azure infrastructure, and Hosted on Anthropic, where it runs on Anthropic infrastructure. The procedure has three steps:

1. Deploy the model's other hosting version as a new deployment.
2. Change the application so that its `model` parameter carries the new deployment name.
3. Delete the old deployment once traffic has moved to the new one.